**`/api/v1/notebooks` (Datadog API)**

`POST /api/v1/notebooks` creates a Datadog notebook from this body:

```
{"data":{"type":"notebooks","attributes":{"name","cells":[...],"time":{"live_span":"1h"}}}}
```

`GET /api/v1/notebooks/{id}` returns a single notebook with all of its cells. `GET /api/v1/notebooks` lists notebooks and accepts `author_handle`, `query`, `is_template`, `type`, `count` and `start`. These calls are documented in the datadog-api skill of Anthropic's claude-tag-plugins repository.